**Short version wanted: does putting Claude Haiku 5.5 workers under a Claude Opus 5.5 lead keep coding quality flat while the bill shrinks?**

The bill shrank, but quality slipped too. Anthropic tested this on 134 repository coding tasks on Claude Managed Agents, with the Claude Opus 5.5 orchestrator (the lead agent) and its Claude Haiku 5.5 subagents both at `medium` effort.

| Setup | Cost per attempt | Passed |
| --- | --- | --- |
| Claude Opus 5.5 alone, `medium` | $4.78 USD | 72.1% |
| With subagents, no added prompt | $3.35 USD | 68.8% |
| With subagents and a 113-word delegation system prompt | $3.27 USD | 67.9% |

Part of the drop in passes, though not all of it, came from the evaluation's own failure rules.